A research software engineer launches an RNA sequencing job for a lab he supports. It crashes early, while preparing the genome index that the aligner needs, before any reads have been mapped.

The pipeline is nf-core/rnaseq 3.22.2, which builds an index for the STAR aligner when none is supplied. The troubleshooting notes on the reference page of the nextflow-development skill, in Anthropic's Bio-Research plugin, suggest two remedies when the STAR index fails.

One is to increase the memory:

```bash
--max_memory '64.GB'
```

The other is to provide a pre-built index, so that the pipeline does not have to build one:

```bash
--star_index /path/to/star/
```

The engineer can add the memory flag to his `nextflow run` command and relaunch. If the lab already has a STAR index for the same genome, he can pass its path instead.